Should a Go web handler build a new agent each time a user asks for help? In Claude Managed Agents, it should not. Agents are persistent, so one creation serves all subsequent sessions, each of which references the agent by ID. A production deployment that provisions in code performs the creation during setup, saves `agent.ID`, and has the handler pass that value to `client.Beta.Sessions.New`. The Anthropic Go SDK method that runs only at setup time is `client.Beta.Agents.New`.